Each workspace record in a Go service at an esports league carries two identifiers, one starting with `slws_` and one that looks like `T01ABCD2EFG`. The developer must pick one when asking for the channels in that workspace along with Claude's settings.

For List Slack Channels in the Claude Tag API (beta, Claude Enterprise organizations only), the right choice is Slack's own ID for the workspace, not the `slws_` ID. It sits in the workspace's `slack.workspace_id` field, which the SDKs spell differently:

| SDK | Field |
|---|---|
| Go, C# | `Slack.WorkspaceID` |
| Java | `slack.workspaceId` |
| PHP | `slack.workspaceID` |

The Go service therefore takes `Slack.WorkspaceID` from each List Slack Workspaces result and sends it on. The `slws_` ID is still worth keeping, because attachments of Bundles (named sets of access) identify workspaces by it.